Usage limits and spend limits were not affected, on any plan, by the extra context that Claude began using in Slack to decide when to reply, according to an Anthropic statement dated August 13, 2026. Anthropic qualified the statement with the word "currently," which ties it to that date. The statement accompanied the beta update in which Claude Tag started reading the whole channel before jumping in.